The ZoomInfo connector for Claude lists 21 tools in the Claude marketplace. Five of them search for and enrich contacts and companies, where enriching means adding data points. The contact tools are `search_contacts` and `enrich_contact`. The company tools are `search_companies`, `enrich_company` and `enrich_company_signals`.